Delete Workspace Member, a beta organization endpoint of the Claude API, answers a successful removal with HTTP 200 and a short JSON object. In Anthropic's example response, the user ID begins with `user_` and the workspace ID begins with `wrkspc_`, while `type` holds the fixed value for a deleted Workspace Member:

```json
{
  "type": "workspace_member_deleted",
  "user_id": "user_01WxYzAbCdEfGhJkMnPqRsTu",
  "workspace_id": "wrkspc_01AbCdEfGhJkLmNpQrStUvWx"
}
```